Eight kinds of GoHighLevel work each have their own skill, or named task, in one Claude marketplace plugin. Viewing the calendar is `show-schedule`, and locating openings is `find-free-times`. New bookings go to `book-appointment`, and changes go to `move-or-cancel-appointment`. Checking confirmations is `confirm-visits`, missed visits belong to `handle-no-shows`, and time away uses `block-time-off`. Anything outside appointments falls to `more-gohighlevel-tools`. All eight are included in Appointment Booking for GoHighLevel.